**How do I know a Claude Managed Agents session is done? Poll something?**

Listen on the event stream. Claude Managed Agents (beta) streams events to your application, so you get real-time updates while the agent works, and the agent emits `session.status_idle` when it has nothing more to do. In the Python SDK, given an existing `session`, open the stream first, send the user message, then read until that event arrives:

```python
with client.beta.sessions.events.stream(session.id) as stream:
    client.beta.sessions.events.send(
        session.id,
        events=[
            {
                "type": "user.message",
                "content": [{"type": "text", "text": "Write and run a hello-world script"}],
            },
        ],
    )

    for event in stream:
        match event.type:
            case "agent.tool_use":
                print(f"[Using tool: {event.name}]")
            case "session.status_idle":
                break
```

Along the way, `agent.message` events carry the agent's text and `agent.tool_use` events name each tool it calls.